The health page of a warehouse-inventory assistant, written in Go, paints a customer green whenever the overall approval looks good. A reviewer asks whether green proves that the customer's bucket is still covered.

It doesn't. The vendor offers Enterprise Frontier Safeguards (EFS) on Claude Platform, and in a customer's user profile a single feature can become `inactive` while `programs.efs.status` stays `active`. In Go and C#, that overall value is `Programs.Efs.Status`. A profile retrieved with `GET /v1/user_profiles/{id}` could hold this in `programs.efs`:

```json
{
  "status": "active",
  "features": {
    "data_retention_exemption": { "status": "active" },
    "cmek": { "status": "active" },
    "storage": { "status": "inactive" },
    "human_review_exemption": { "status": "active" }
  }
}
```

Here `storage`, which lets traffic use a bucket that the platform or customer holds, is off. The health page should read all four feature statuses. Anthropic also sends a `user_profile.program_status_updated` event when a feature becomes `inactive`.